A screen 1920 wide and 1080 high for Claude's containerized desktop comes from adding two flags to the `docker run` command:

```bash
-e WIDTH=1920 -e HEIGHT=1080
```

Those numbers are an example, and the same two environment variables, `WIDTH` and `HEIGHT`, are the general way to choose a screen size. They apply to the Anthropic Computer Use Demo, found in the anthropics/claude-quickstarts GitHub repository.